**Fluff in a hill-climbed prompt**

Fluff is vague, unfalsifiable advice that settles into a prompt like sediment while a Claude-powered app is hill-climbed, that is, edited and re-scored on a fixed eval over many rounds. It does two kinds of harm: it costs tokens, and it dilutes the instructions that matter. Fluff accumulates when the loop omits its de-fluff pass, a cleanup that belongs in every round.